**Having Claude make changes in Microsoft 365**

A member who wants Claude to post a Microsoft Teams message, edit or create a SharePoint or OneDrive file, change mailbox settings, handle a draft or a calendar event, or send an email needs more than search. Those actions, performed on the member's behalf, come from the write tools of the Microsoft 365 connector. An organization that only wants to look things up can leave write tools off, because reading and searching behave identically with or without them.